Tomás runs operations at a print shop and is revising a skill that processes customer documents. One draft lost to another, and before editing he wants a plain account of what the better draft did well and where the other fell short.

In the skill-creator plugin (anthropics/claude-plugins-official), the post-hoc analyzer writes this into `analysis.json` as two lists of strings, `winner_strengths` and `loser_weaknesses`. The schema's sample entries look like this:

```json
"winner_strengths": [
  "Clear step-by-step instructions for handling multi-page documents",
  "Included validation script that caught formatting errors"
],
"loser_weaknesses": [
  "Vague instruction 'process the document appropriately' led to inconsistent behavior",
  "No script for validation, agent had to improvise"
]
```

In that sample, clear steps and a validation script count as strengths, while a vague instruction and a missing validation script count as weaknesses. Tomás reads his own two lists side by side to decide what to keep and what to rewrite.